**Q: Where do I go to start a design with Claude Design? Is there only one entry point?**

There are three, so you can begin wherever you already work with Claude:

1. **In any conversation**, on the web or in the desktop app, ask for a prototype, a mockup or a set of screens.
2. **From the sidebar**, open Artifacts, choose Design under "Make something new", and describe what you want in the conversation that opens.
3. **In Claude Code**, inside your repository, ask for the prototype, mockup or screens the same way.

The Claude Code route has one extra benefit: Claude can also read your product's code there. In each case, the request is a description of what you want Claude Design to build.